Why add disk usage to your checks once a rollback of self-hosted Claude Managed Agents is done? Sessions that go idle are holding on to their `/workspace` files instead of having them removed after the usual limit. That happens because the rollback procedure has you turn off idle cleanup, and it can stay off for a while: until the next upgrade on 0.17.x or earlier, or until the idle limit has passed after a restore.